How soon can production requests begin after Enterprise Frontier Safeguards (EFS) is turned on for a workspace? For this beta feature on Claude Models on Google Cloud (Anthropic managed), the answer depends first on whether another workspace already writes to your bucket. If one does, object arrival can't time the switch, and you ask the Anthropic account team before sending real traffic. If none does, keep to test requests until 10 minutes have gone by since the first new object showed up in your organization's folder under `safeguards-data/slab/`.